**Q: Just curious before I try it: once the marketing plugin's draft-content skill hands over a draft, is that the end, or does something come after?**

A: More follows. The skill in Anthropic's anthropics/knowledge-work-plugins repository tells Claude to present the draft with clear formatting and then add three things: a brief note on the brand voice and tone applied, any SEO recommendations for web content, and suggested next steps such as "Review with your team", "Add customer quotes" or "Pair with a visual". Claude is then instructed to ask: "Would you like me to revise any section, adjust the tone, or create a variation for a different channel?"